While cleaning up a recipe app's meal-planning agent, a developer finds no Claude keys in the repository or the prompts. Months ago he moved the company's key into the platform's credential store, and he assumes it can stay there.

In Claude Managed Agents (beta), that store is a vault, and putting a key in one doesn't exempt it from cleanup. For `limited` cloud sandboxes, keys from the session's organization (the one running the session) and from trusted organizations (others that an admin has allowed in the Claude Console) should be removed even when a vault holds them.

The main migration takes out only other organizations' API keys, so this is a follow-up job. He checks the vault credentials for API keys from any Claude organization and finds the sandbox code that uses each one. Next he moves those remaining calls out of the sandbox and removes the keys.